Models API queries give an application the capabilities and limits of Claude Haiku 5.5 in a form that code can act on. Software built on Claude Platform can ask this API about the model whose ID is `claude-haiku-5-5` and read the answer programmatically. The query covers two kinds of information: what the model is able to do and the limits it works within.